**Q: Listing Zoom Room devices and getting device information sound like the same permission. Do both use `list_devices`?**

They don't. In the granular OAuth scopes reference of the partner-built Zoom plugin (part of Anthropic's knowledge-work-plugins repository), only List Zoom Room devices uses that resource, as `zoom_rooms:read:list_devices:admin` or `zoom_rooms:read:list_devices:master`. Get device information is listed with `zoom_rooms:read:device_profile:admin`, which is the same admin scope shown for the Get a device profile endpoint. The levels differ as well: List Zoom Room devices appears with both `:admin` and `:master`, while Get device information appears with the `:admin` scope only.